Writing tests for a Python project, a junior developer reaches for his usual habit: import the module, call its functions and check the return values. He has been asked to confirm a fix in one of the release helpers of claude-agent-sdk-python and wonders whether the habit applies there.

The repository's `verify` skill draws a line between two kinds of code. The SDK itself is a library, and it is driven through an import:

```python
import claude_agent_sdk
```

The `scripts/` directory is different. It holds a set of CLIs, command-line programs that the release workflows run. The skill's instruction for them is to "Verify them by running them, not by importing them." So he invokes a script such as `scripts/download_cli.py` as a program, inside the skill's sandbox of stubbed tools, the way a release workflow would invoke it.